**What exactly is a "tool" in MCP? Is it a plugin, a function, something else?**

In the Model Context Protocol (MCP), as specified in version 2026-07-28, a tool is something a server exposes so that a language model can invoke it. Tools are how a model reaches systems outside itself: one tool might query a database, another might call an API, and a third might perform a computation. Two things describe every tool. The first is a name, which identifies that tool uniquely, such as `get_weather`. The second is metadata that describes the tool's schema. If you want a model to look something up in your database through MCP, you would run an MCP server that exposes that lookup as a named tool with its schema.